**Pull request description: record `response.usage` for every Claude API call (Python)**

**What changes.** After each Claude API response, the service writes one log line with a timestamp and the complete usage object.

```python
import logging
import time

log = logging.getLogger("claude_usage")

def record_usage(response):
    log.info("ts=%s usage=%s", time.time(), response.usage)
```

**Why.** The service has never stored usage, so our cost analysis rests on reading the request-building code. With no logs, no usage and cost reports and no bill total, we can rank savings only in relative buckets like "largest" or "small." App-side usage logs would let us state each savings ceiling as a percentage of the current bill.

A representative day of these lines turns three guesses into measurements: the prompt-cache hit rate, the input/output token split, and thinking-token spend. Analyzing them costs nothing in API calls, because the data comes from traffic we already send.

**Why the whole object is logged.** Two nested fields matter where a response carries them. `usage.output_tokens_details.thinking_tokens` reports thinking spend directly. `usage.iterations` lists the tokens of server-side steps such as compaction.

**Warning for whoever analyzes the logs.** For a request that ran a server-side step, the top-level counts must not be read alone. That step's tokens are itemized under `usage.iterations`, so sum the iterations.

**Classification and scheduling.** This diff counts as a free win in its own right, the category of change that does not lower output quality. The cost work does not wait for it. We continue on the estimate from the code until a representative day has been collected.